For analyzing a business process that already exists and getting recommendations on how to improve it, Anthropic publishes a skill named `process-optimization`. It comes with the Operations plugin, which is kept in the GitHub repository anthropics/knowledge-work-plugins. These commands add the repository as a plugin marketplace and install the plugin that contains the skill:

```bash
claude plugin marketplace add anthropics/knowledge-work-plugins
claude plugin install operations@knowledge-work-plugins
```